Tomás is weighing several things in his first month at a software company: his partner is expecting, he hasn't picked a health plan, and he isn't sure when his shares start to become his. He wonders whether one tool can handle all three questions.

All of them fall among the common topics of the policy-lookup skill in Anthropic's human-resources plugin. Its PTO and Leave topic covers vacation, sick leave, parental leave, bereavement and sabbatical. Its Benefits topic covers health insurance, dental, vision, 401k, HSA/FSA and wellness. Its Compensation topic covers pay schedule, bonus timing, equity vesting and expense reimbursement. Tomás's three questions map to parental leave, health insurance and equity vesting, one from each area. He can take them in turn:

```
/policy-lookup parental leave
/policy-lookup health insurance
/policy-lookup equity vesting
```